**Staggered reveals over scattered effects**

Small animated touches spread around an interface delight users less than one carefully arranged page load whose elements appear in sequence, timed with `animation-delay`. A developer who wants Claude Opus 4.5 or Claude Opus 4.6 to spend its animation effort on such high-impact moments can say so in the system prompt. The same guidance steers plain HTML pages toward CSS-only techniques and React projects toward the Motion library, provided that library is available. Anthropic's sample snippet `<frontend_aesthetics>` includes these instructions.